**I assumed `bundle-artifact.sh` keeps source maps in its build. Is that so, and what else does it do under the hood?**

No, it builds without source maps. In the web-artifacts-builder skill from Anthropic's anthropics/skills repository, `scripts/bundle-artifact.sh` turns a React app into a single HTML artifact by doing four things. It installs the bundling dependencies, which are parcel, @parcel/config-default, parcel-resolver-tspaths and html-inline. It creates a `.parcelrc` config with path alias support. It then builds with Parcel, leaving source maps out, and inlines all assets into a single HTML file using html-inline. The output is `bundle.html`, which can be shared in a Claude conversation as an artifact.